**`outputFormat` (TypeScript Agent SDK)**

`outputFormat` defines the output format for agent results in the TypeScript Agent SDK and is the option behind structured outputs. It is passed in the `Options` object of `query()`, defaults to `undefined`, and has the shape `{ type: 'json_schema', schema: JSONSchema }`. The `type` field holds the literal `'json_schema'`, while `schema` holds the JSON Schema itself.

```typescript
const options = {
  outputFormat: {
    type: "json_schema",
    schema: { type: "object", properties: { summary: { type: "string" } } },
  },
};
```